**Where does the compaction block go in the next request?**

*I got a `compaction` block back from the Claude API. I was going to append it to the end of my history and keep the old messages above it. Is that the idea?*

That has it backward. In on-demand compaction (beta, header `compact-2026-09-04`), the `compaction` block is the signed summary Claude returns, and it substitutes for the messages it covers. Remove those summarized messages, place the block at the start of `messages`, and add your next turn after it. Suppose you compacted four messages: user 1, assistant 1, user 2 and assistant 2. The following request holds only the block and then user 3. Claude gets the summary in the position those four messages used to occupy.